`transcripts/` is the prefix that stores transcripts in a customer-held Amazon S3 bucket set up for Enterprise Frontier Safeguards (EFS) on Claude Platform. Anthropic works there through the IAM role `anthropic-efs-${RoleDigest}-transcripts`, where `${RoleDigest}` is a value the CloudFormation template substitutes. That role writes transcripts, lists them and permanently deletes them, but it cannot read one. The review role, `anthropic-efs-${RoleDigest}-review`, is equally unable to read a transcript.